A note-syncing desktop app logs people in with Claude and later wants to check that their access hasn't ended. The developer looks in the token response for something to renew with and finds nothing.

Signing in with Claude (in beta) returns a `refresh_token` only when the sign-in included the `offline_access` scope. That scope gives the app a refresh token representing the other scopes that it requested.

A settings change has to come first. An app created for sign-in begins with `openid`, `email`, and `profile` turned on, and `offline_access` isn't among them. The developer opens the app's **Permissions** tab, turns on **Offline access**, and then adds the scope to the authorization request, for example with this `scope` value:

```
openid email offline_access
```

The app can then refresh when it needs a current ID token, the token that identifies the person.